`${CLAUDE_PLUGIN_ROOT}` is the variable for portable path references in Claude Code plugins, and the advanced example of the plugin-structure skill (plugin-dev plugin, anthropics/claude-plugins-official) uses it in `.mcp.json`. There, the sample enterprise-devops plugin begins the `args` path of each bundled MCP server script with the variable, followed by the script's location under `servers/`:

```json
"args": ["${CLAUDE_PLUGIN_ROOT}/servers/kubernetes-mcp/index.js"]
```